# Worked example: testing a coworker's server file with the MCP Inspector

Dana receives `priya-mcp.json`, a file of Model Context Protocol servers that her coworker Priya wrote. Dana wants to connect to those servers under a different protocol era without changing the file.

**Choosing the file flag.** Dana did not write the file, so she passes it with `--config` and not `--catalog`. The same choice suits a client application's config or one checked into a repo, because `--config` guarantees that the Inspector will not touch the file. It also changes what a mistyped path does. A catalog path that does not exist yet gets seeded, and in the CLI or TUI the result is an empty `{ "mcpServers": {} }` with no sample servers. A read-only `--config` file is never seeded.

**First attempt, in the default web client.**

```bash
mcp-inspector --config ./priya-mcp.json --protocol-era legacy
```

The web client refuses this. It rejects `--protocol-era`, and likewise `--header`, whenever a `--catalog` or `--config` file is present. On the web, `--protocol-era` needs an ad-hoc target, which is a server named directly on the command line.

**Second attempt, in the TUI (terminal UI).**

```bash
mcp-inspector --tui --config ./priya-mcp.json --protocol-era legacy
```

The TUI, like the CLI, layers the flag on top of the file's settings, so `legacy` overrides any `protocolEra` that Priya set. The other accepted eras are `auto` and `modern`.

**Limiting a skills verification run.** Dana also wants a smaller budget than the file's `skillCatalogMaxSkills` and `skillCatalogMaxBytes` give. Two flags, defined only by the CLI and TUI, override those values with a maximum skill count and a maximum number of bytes read:

```bash
mcp-inspector --tui --config ./priya-mcp.json \
  --skill-catalog-max-skills 10 --skill-catalog-max-bytes 500000
```